"Have these advisers ever done it themselves?" a manufacturing CEO asks before agreeing to hear a pitch on giving an AI assistant to his whole workforce.

In the case of Bain & Company, the answer is yes. Bain rolled out Claude, Anthropic's AI, to all 19,000 of its employees. Claude is one part of the firm's suite of AI platforms and tools, and staff use it both for client work and for internal operations. The global partnership that Bain and Anthropic announced on August 25, 2026 builds on this firm-wide deployment. Bain now treats its own rollout as a reference point when it advises clients on enterprise rollouts.